`/ip-legal:cold-start-interview` is the command that launches the setup interview in the ip-legal (IP Counsel) plugin from Anthropic's anthropics/claude-for-legal repository. Both of its flags are optional. `--redo` runs the interview again on a plugin that is already configured, and `--check-integrations` only re-probes the integrations. The three forms are:

```
/ip-legal:cold-start-interview
```

```
/ip-legal:cold-start-interview --redo
```

```
/ip-legal:cold-start-interview --check-integrations
```